Claude Opus 5.5 rebuilds a calculation in its signal audit workbook, and shows its work, when you report a wrong figure. The signal audit is the tab showing which screening criteria in your uploaded data predict success. If you recount one of its numbers from the raw rows of your export and get a different result, tell Claude which number is off. The response is a redone calculation with the working laid out.